**Q: npm package name for the Agent SDK in TypeScript? My old project has `@anthropic-ai/claude-code`.**

Use `@anthropic-ai/claude-agent-sdk`. When the Claude Code SDK became the Claude Agent SDK, the package for TypeScript and JavaScript moved from `@anthropic-ai/claude-code` to that new name. It applies both when you install and when you import:

```bash
npm install @anthropic-ai/claude-agent-sdk
```

```typescript
import { query } from "@anthropic-ai/claude-agent-sdk";
```

Since your project still references the old package, replace the name in your import statements and in `package.json` as well. The Python package was renamed too, but it has its own unscoped name, `claude-agent-sdk`.